`CLAUDE_CODE_DISABLE_FILE_MENTIONS=1` is an environment variable, available on Claude Code v2.1.299 or later, that stops only `@` file mentions from expanding into file content. Claude receives the mentioned paths and a note to read them with its file tools, and your `PreToolUse` hooks see each file read as a tool call. Use it in the Claude Agent SDK in place of `CLAUDE_CODE_DISABLE_ATTACHMENTS`, which also turns off task list nudges, file-changed notes and the skill list.